`com.anthropic.models.beta.files` and `com.anthropic.models.beta.sessions` are the two Anthropic Java SDK packages that hold the file classes used with Managed Agents. The first contains `FileUploadParams`, for uploading a local file, and `FileListParams`, for listing files. The second contains `BetaManagedAgentsFileResourceParams`, which describes an uploaded file to be attached to a session. Both packages sit under the SDK's beta models.

```java
import com.anthropic.models.beta.files.FileListParams;
import com.anthropic.models.beta.files.FileUploadParams;
import com.anthropic.models.beta.sessions.BetaManagedAgentsFileResourceParams;
```